**What an HTTP 409 from a Workspace update can be**

A client that updates Workspaces through the Claude API and receives status 409 has three endpoint-specific codes to tell apart in `error.details.error_code`. If another request changed a storage setting mid-run, the code is `storage_changed_concurrently`. If another request changed the Workspace, it is `workspace_changed_concurrently`. The third 409 code of the beta Update Workspace endpoint is `external_key_changed`.